**An employee's account was deleted and their plugin vanished from our list, with no deletion event. Is there an endpoint for deleted plugins?**

There isn't. The Claude Enterprise Plugins API does not report deletions; a deleted plugin is just missing from the next list.

The Compliance API Activity Feed doesn't fill the gap completely. No per-plugin event is emitted when a plugin is removed by a Git synchronization, by deleting its marketplace (which records one `marketplace_deleted` event), or by deleting a member's account or the organization. Your case is the account deletion.

To catch these removals, periodically re-list the full inventory with `GET /v1/organizations/plugins`, continue until `next_page` is `null`, and compare the result with your stored copy.